**Clearing a backlog of unreconciled months**

A person who has fallen several months behind on reconciling accounts does not need to have each month finished before the next begins. February can be in progress while January is still under analysis. Cowork, the workspace in Claude, makes this possible because Claude can coordinate the months as workstreams that run in parallel.